**These archives came off our own infrastructure, so they're as trustworthy as anything else we host, aren't they? I mean the `/workspace` tarballs saved from self-hosted Claude Managed Agents sessions.**

Where they were stored isn't the deciding point. An agent wrote the files, so handle them as untrusted. Start by checking that the archive lists what you expect:

```bash
tar -tf "workspace-$session.tar"
```

That filename is the Docker Compose export, and a Kubernetes copy is named `$SANDBOX.tar`. Unpack the archive in an empty directory, and don't run `git` in it. The restriction includes indirect runs, so watch for an editor or a shell prompt that calls `git` for you when you open or enter the folder.